**If I have the Code Modernization pane turned on, it'll stop Claude from editing my legacy code, right?**

The pane won't do that. The Code Modernization plugin's early-access live progress pane only watches: it does not block or rewrite any edit or command. What keeps the legacy code read-only is the workspace's own permission rules, specifically a rule that denies this pattern:

```
Edit(/legacy/**)
```

The plugin's README covers this under the heading "Set it up so it runs smoothly". Protection for the legacy tree therefore depends on having that deny rule in place, whether or not the pane is on screen.